The `tool_use` block, rather than the turn, is the unit at which human confirmation should be checked in Claude computer use (`computer_toolset_20260801`). One response may be a batch action, meaning several blocks that run in order, and a batch can complete a multistep action within that single turn. An application that asks a person to confirm consequential actions, such as completing a financial transaction, should make the check before each block runs.